**Q: kubectl commands to check a Claude Enterprise MCP tunnel's connection after forward proxy setup?**

On a Helm install, list the gateway pods, then search the logs of their `tunnel-client` containers:

```bash
kubectl -n mcp-tunnel get pods -l app.kubernetes.io/component=gateway
kubectl -n mcp-tunnel logs -l app.kubernetes.io/component=gateway -c tunnel-client --prefix --tail=-1 |
  grep -E "relay authenticated|at capacity"
```

If your install has a name other than `mcp-tunnel`, substitute it in both commands. The first should report `2/2` under `READY` for each pod. The second should return `relay authenticated` lines, meaning Anthropic accepted the connect token, that list your route names, with no `at capacity` line among the results.